**My hero sections always come back as one flat color. What should I tell Claude to get something richer behind the content?**

Ask for atmosphere and depth. That is how the Claude Cookbook's frontend aesthetics prompt from October 2025 frames backgrounds: Claude should create atmosphere and depth rather than defaulting to solid colors. The prompt offers three techniques, which are layering CSS gradients, using geometric patterns, and adding contextual effects that match the overall aesthetic. You can borrow its wording directly:

```text
Backgrounds: Create atmosphere and depth rather than defaulting to solid colors. Layer CSS gradients, use geometric patterns, or add contextual effects that match the overall aesthetic.
```

One caution on gradients: the same prompt lists purple gradients on white backgrounds as a clichéd color scheme to avoid.